**Q: I assumed Claude's generic design taste was basically fixed and that prompting wouldn't change much. Is that right?**

No. Anthropic's article "Improving frontend design through Skills" (November 12, 2025) describes Claude as highly steerable with the right prompting. It gives two examples of short instructions that improve results immediately: "avoid Inter and Roboto" and "use atmospheric backgrounds instead of solid colors." The difficulty Anthropic points to lies elsewhere. The more specialized a task is, the more context the prompt has to supply, and good frontend guidance covers typography principles, color theory, animation patterns and background treatment. You have to state which defaults to avoid and which alternatives to prefer along each of those dimensions.